# How to create a Claude smart report

Smart reports analyze how a team uses Claude and what that work costs at list price. They are available on Claude Enterprise plans and are off by default until an Owner or Primary Owner enables them. Organizations with customer-managed encryption keys, a HIPAA configuration, or a hybrid deployment that runs inference on their own cloud provider can't use them.

**Who can follow these steps:** Primary Owners, Owners, Admins, and custom roles with analytics view access. Delegates with scoped access can too, limited to their assigned groups, departments, or cost centers.

1. Open **Analytics > Smart reports** (claude.ai/analytics/insights) and click "New report."
2. Type a name.
3. Select a team or department. This option requires at least one RBAC (role-based permissions) group, or SCIM provisioning with department or cost center fields in the user payload.
4. Select a date range, up to the last 28 days.
5. Select the products to include.
6. Preview how many sessions will be sampled.
7. Click "Add files" to supply documents that help Claude tailor the report.
8. Choose who to share the report with.
9. Optionally turn on "Allow attributed view for people you share with." It is offered only when the org-level "Allow attribution to individual users" toggle is on.
10. Choose a report template, the questions Claude will answer, and any custom insights, adjusting them as needed.
11. Click "Create report."

Expect to wait a few hours, or longer at busy times. An email tells you when the report is ready, and it also appears in the "Smart reports" list on the same Analytics page. Each organization can run up to 10 reports per month at no charge. Queued and in-progress reports count toward that limit, and failed ones don't.